The active profile is the named configuration file that the Anthropic SDK selects from its configuration directory, written `<config_dir>`. Its name is resolved in three steps:

1. `$ANTHROPIC_PROFILE`
2. The contents of `<config_dir>/active_config`
3. The literal name `default`

`active_config` is a one-line file. Running `ant profile activate <name>` writes it. `ant auth login` writes it too, in two cases: when the command names a profile, or when the file doesn't exist yet.